"Summarization with Claude", the Claude Cookbook guide of August 7, 2024, arranges its techniques from simple to advanced. After setup and data preparation, it begins with basic summarization, moves to multi-shot basic summarization, continues with advanced techniques, and then presents Summary Indexed Documents, which it labels an advanced RAG approach. Evaluations and iterative improvement follow these techniques, and the guide ends with a conclusion and best practices.